Revoking the setup token is the first certificate task in one specific case of a Claude Enterprise MCP tunnel install with Helm: you chose "Your own CA" or "Your own server certificate", and the tunnel already has a setup token. An Owner's setup token is what lets the tunnel stack's setup component add a certificate authority (CA) through the tunnel certificate API, which is in beta. Revoke that token and check the tunnel's CAs before any other certificate work. Then continue with your option's steps, and skip the revocation step when it comes up later.